An eight-digit number at the end of a Claude API model ID is a snapshot date, and it marks a model from before the Claude 4.6 generation. Claude Haiku 4.5, for instance, has the ID `claude-haiku-4-5-20251001`. Models from the 4.6 generation onward carry no such date. For the earlier models, the name and version numbers come first and the date comes last, in this dated format:

```text
claude-{name}-{major}-{minor}-{YYYYMMDD}
```